**Keeping a browser agent away from `169.254.169.254`**

The address `169.254.169.254` is the cloud metadata address, and it lies in a link-local range. Deny link-local and private ranges, for IPv6 as well as IPv4, so that pages Claude visits can't lead the browser there. Next, limit outgoing connections to the task's hosts, looking up their names at container startup if your rules work on IP addresses. Finally, let DNS queries go to the container's resolver and nowhere else. Together these rules form the container egress policy for the beta browser toolset in the Anthropic Python and TypeScript SDKs.